**Q: One of our analysts stars her important Cowork tasks and archives the finished ones. She figures those are safe from the auto-cleanup. Is she right? We have the HIPAA configuration on.**

No. With the HIPAA configuration applied, Claude Desktop deletes Cowork (local mode) tasks that have been inactive for longer than `cleanupPeriodDays`, the retention setting that defaults to 30 days, and starred and archived tasks are included. What matters is activity: running a task or opening it counts.

There is one exception. Task folders for background sessions that Dispatch created are not removed by the cleanup, and they stay on the computer until you, the administrator, delete them. For anything your analyst needs to keep, she should copy the work out of the task folder to a location your records policy allows.